**A missing message loop and Zoom SDK timeouts**

A missing message loop, meaning the app is not processing the Windows messages that deliver SDK callbacks, is the usual cause of authentication timeouts in the Zoom Windows SDK. That claim comes from the Windows message loop guide in the Zoom plugin (anthropics/knowledge-work-plugins), which says "usually" rather than always. The same guide lists a meeting join timeout as the same issue, so both failures point to one thing to check.